**Telling Claude Platform on AWS which workspace a request is for**

The AWS URL for creating a Claude Managed Agents session, `https://aws-external-anthropic.$AWS_REGION.api.aws/v1/sessions`, holds a region but no workspace ID. In the curl example for this beta endpoint, the workspace is identified by a header instead, sent together with the SigV4 signing options and the `x-amz-security-token` header. Its value is taken from `$ANTHROPIC_AWS_WORKSPACE_ID`, and the line reads `-H "anthropic-workspace-id: $ANTHROPIC_AWS_WORKSPACE_ID"`, using the header `anthropic-workspace-id`.